# A pairing session: the first flagged-message read

Priya, an admin of a Claude Console organization, shows Tom how to investigate a Safety Case on Claude Platform with the Safety Cases API (beta) and the Python SDK.

**Tom:** The case has a `transcripts` list. What do I do with it?

**Priya:** Each entry has an `item_id` that points to a flagged message. You fetch it like this.

```python
import anthropic

client = anthropic.Anthropic()

item = client.beta.compliance.review.items.retrieve("msg_01XFDUDYJgAACzvnptvVoYEL")

print(item.to_json())
```

You get back a `compliance_review_item` with the message and the sender that Anthropic recorded.

**Tom:** There's no key in that constructor.

**Priya:** That's intended. The read uses an access token with the `flagged_messages:read` scope, and the SDK and the CLI find it through your sign-in or federation settings. Before you run it, unset `ANTHROPIC_API_KEY`, `ANTHROPIC_AUTH_TOKEN`, and any other variable that overrides the token.

**Tom:** Where does the token come from?

**Priya:** A workload gets it through Workload Identity Federation. On your own computer, you sign in with the CLI. You need the admin role in the Console organization.

```bash
ant auth login --profile flagged-messages --scope flagged_messages:read
```

**Tom:** This case is in another workspace. Do I sign in again?

**Priya:** No. The token reaches all the workspaces in its organization, even if you got it for just one.

**Tom:** Anything to watch for?

**Priya:** `flagged-messages` is now the active profile for every client on your machine. Its token does nothing except read flagged messages, so other requests that use it fail. When you finish, run `ant auth logout --profile flagged-messages` and switch back to your previous profile. With no other profile, run `ant auth logout --all` instead.